Every Monday, Ingrid tells her review helper in Claude Code the same things: she prefers early returns, and it should stop flagging one generated folder. The next conversation starts without those corrections.

The `memory` field gives a custom subagent a persistent directory that survives across conversations, where it builds up knowledge such as her preferences, her corrections and project decisions:

```yaml
---
name: code-reviewer
description: Reviews code for quality and best practices
memory: user
---

You are a code reviewer. As you review code, update your agent memory with
the review preferences and corrections you're given.
```

Subagent memory is part of auto memory. If Ingrid has turned auto memory off with the `autoMemoryEnabled` setting or `CLAUDE_CODE_DISABLE_AUTO_MEMORY`, the field has no effect. The subagent then launches without the memory instructions or the memory tool access.